**Q: My launcher passes `--await-initialize` together with `--bg` to Claude Code. It used to start, and now it's refused. Why?**

Claude Code 2.1.326 (November 16, 2026) changed `--await-initialize` to be refused in two combinations: with `--bg`, and with `--worktree --tmux`. Those modes never read the initialize request. Before the change, Claude Code started anyway, but without the fields that the initialize request carries, so your launcher's earlier runs were not receiving those fields. The refusal replaced that start. If you need the fields from the initialize request, don't combine `--await-initialize` with `--bg` or with `--worktree --tmux`. If you need one of those modes, drop `--await-initialize`.